**Bad parameters versus bad permissions**

A library's book-recommendation kiosk is getting its first Claude billing link, and the developer trimmed the request to a minimum. Two different refusals came back, and she wants to tell them apart.

The pushed authorization request (PAR) and token endpoints of Claude Platform OAuth (a Beta Service) return `invalid_request` when a required parameter is missing or invalid. Examples are a missing `state`, a missing PKCE challenge, and a `user_profile_id` that isn't an active user profile in her own organization. PKCE with `S256` is required on every authorization request.

`invalid_scope` points at scopes instead. It appears when the scope isn't allowed for the app, when a refresh of a billing connection includes a `scope` parameter, or when `billing:attribution` was removed from the app. To refresh a billing connection, she sends `grant_type=refresh_token`, the `refresh_token`, and client authentication, with no `scope`.